**Coming from screenshot-driven automation, my loop is always capture, find, click. Can the browser use tool skip a step?**

Yes, the step of finding the element in an image. When your application answers a `read_page` call from Claude's browser use tool (`browser_toolset_20260801`), the returned text tags every element with a reference, as in `link "Getting started" [ref_2]`. Claude can act on that reference in its next turn.

Take a request to claude-opus-5-6 asking how to get started on example.com/docs. After `navigate` and `read_page`, the model holds `ref_2` and can click it to open the getting-started page, with no need to locate the link in a screenshot first. Screenshots and viewport coordinates remain available in the toolset alongside references.